**List Memory Stores with curl on the Claude API**

List Memory Stores, a beta endpoint, is called on the Claude API at `https://api.anthropic.com/v1/memory_stores`. The curl command below sends a GET request with three headers: the API version `2026-10-21`, the beta name `agent-memory-2026-07-22`, and the API key from the environment variable `ANTHROPIC_API_KEY` as a bearer token.

```bash
curl https://api.anthropic.com/v1/memory_stores \
    -H 'anthropic-version: 2026-10-21' \
    -H 'anthropic-beta: agent-memory-2026-07-22' \
    -H "Authorization: Bearer $ANTHROPIC_API_KEY"
```